An image search bot, an enterprise ERP integration and a full CRUD app each have a sample repository that Zoom Team Chat developers can study. Image search is shown in `zoom/unsplash-chatbot`, the enterprise case in `zoom/zoom-erp-chatbot-sample`, and the create-read-update-delete app in `zoom/task-manager-sample`. All three are on GitHub under the `zoom` organization and are listed as sample code by the `build-zoom-team-chat-app` skill in the Zoom plugin for Claude.